**Passing or removing a resumption token on a retry**

Two opposite steps apply to a resumption token handed to an Anthropic TypeScript SDK message thread (beta), and the deciding question is what happened to your message. A retry needs the token supplied once more when the thread didn't keep the message. When the thread did keep it, the token is still stored and would travel along if the same params were used for different messages. Take it out in that case. The place where it stays is `thread.params`.